The maximum request size for PDF support is 128 MB on the first-party Claude API, and the figure varies by platform. It measures the whole request payload, including any other content sent next to the PDFs. For large PDFs, one way to keep the payload small is to upload the file with the Files API and reference it by `file_id`, the identifier of the uploaded file.